**Q: Scoping step in the privacy-legal reg-gap-analysis skill: what gets checked?**

Scoping is the first step of the reg-gap-analysis skill in the privacy-legal plugin of Anthropic's claude-for-legal repository, and it happens before any comparison with company practice. Two of its questions are whether the regulation applies and when.

For applicability, the skill looks at jurisdiction (whether the company has data subjects there), thresholds (revenue, user count or data volume) and sector carve-outs.

For timing, it looks at the effective date, the enforcement date and any phase-in. The skill treats the first two as separate dates and notes that the enforcement date is often later than the effective date.